**Q: Beyond better docs, what new functionality did the agent ask for in the Claude Cookbook calculator evaluation?**

The sample report in the "Tool evaluation" notebook (September 10, 2025) includes written feedback from the agent after each task; the notebook's Python loop sets `model = "claude-sonnet-4-6"`. Across the sphere, standard deviation and pH tasks, the agent proposed four kinds of additions to the calculator tool:

- Common math and statistics functions: `round()`, `sum()`, `mean()`, `std()`, `log`, `exp`, `sqrt`, `math.floor()` and `math.ceil()`.
- A parameter for specifying the decimal precision of the result.
- Variable assignment and multi-line operations, to simplify complex calculations.
- Specialized calculations for common needs, such as standard deviation or pH.

The agent said such changes would reduce manual workarounds and the need to break complex calculations into many basic arithmetic steps.